**So if I hand Clinical Trial Forecast my papers and protocols, they end up in sources/docs/ and that's the only document folder, whatever else a prompt names?**

Correct. During a run of the Clinical Trial Forecast skill, found in the anthropics/life-sciences repository, the documents supplied by the person are in `sources/docs/`, and the file `sources/INDEX.tsv` lists them. Any other document folder named in a prompt does not exist in the run. A helper agent that meets such a folder name in its prompt will therefore find the supplied documents under `sources/docs/` and can consult `sources/INDEX.tsv` for the list of them.